`CreateUserProfile` and `ListUserProfiles` are the IAM actions for `POST /v1/user_profiles` and `GET /v1/user_profiles` on Claude Platform on AWS. On the single-profile path `/v1/user_profiles/{id}`, `GetUserProfile` covers `GET`, `UpdateUserProfile` covers `POST`, and `DeleteUserProfile` covers `DELETE`. A sixth action, `CreateUserProfileEnrollmentUrl`, covers `POST /v1/user_profiles/{id}/enrollment_url`. The whole group uses the `aws-external-anthropic` prefix and is recorded by CloudTrail as Data events.